**Three workloads, one question: delegate or not?**

An orchestrator is a frontier Claude model that runs the loop and hands bulk subtasks to lower-cost worker models. Anthropic's measurements found delegation ahead in just two situations, so the shape of the work settles most cases. Consider three teams.

*Team A debugs a failing build.* Every step depends on the result of the one before. For a single dependent chain, the model that would have been the orchestrator did better alone at lower effort in every case Anthropic measured on earlier models, namely the harder BrowseComp set and DeepWideSearch. Independent external work reports the same pattern. The finding also covers work that fits in one context and has no long cost tail. Team A should lower effort and skip delegation.

*Team B searches a codebase too large for one context window.* This is one of the two winning situations, measured on an internal defect-search benchmark. Team B has a real case for an orchestrator.

*Team C answers routine lookup questions, a few of which run far more expensive than the rest.* Routine work with such a long cost tail is the other winning situation, measured on an easy slice of BrowseComp with earlier models. The evidence has a limit: it includes only problems the delegated configuration got right in every run. Team C should therefore measure first, tracking accuracy along with cost.

Teams B and C would build the same way, with multiagent orchestration in Claude Managed Agents. They configure one orchestrator agent plus the subagents it is able to call, and each agent is assigned its own model.